A request to remove a workspace member through the Claude API may fail with one of the general HTTP errors that any method can produce, or with a code listed for this endpoint. To read such a code, look at `error.details.error_code` in the response body. For Delete Workspace Member (`DELETE /v1/organizations/workspaces/{workspace_id}/members/{user_id}`), the listed code is paired with HTTP status 403 and is named `sandbox_egress_restricted`.